**Measuring how often users accept Claude Code's proposed actions**

When Claude Code proposes a tool action, the user can accept or reject it, and the Claude API's usage report (`GET /v1/organizations/usage_report/claude_code`, beta) tallies both outcomes for each tool type. A record might show `multi_edit_tool` with `accepted` at 12 and `rejected` at 1, and `notebook_edit_tool` with 5 and 2. From these counts a dashboard can compute acceptance rates per tool. They are stored in the record's `tool_actions` map, keyed by tool type.